Tomasz, a data analyst on Linux, has finished a folder of instructions and a chart script for Claude. His terminal is open inside that folder, and his first instinct is to compress everything he sees there. That would give the archive the wrong layout.

What he built is a custom skill, a folder with a `SKILL.md` file that Claude loads when a task matches its description. Claude expects the uploaded ZIP to have the skill directory as its top level. Where the `zip` command is available, such as on macOS and Linux, he moves up to the parent folder that contains `my-skill` and runs:

```bash
zip -r my-skill.zip my-skill/
```

Running it from the parent makes the directory the top level of the archive. A colleague who uses a different ZIP tool gets the same result by compressing the skill folder itself rather than the files inside it.